Whether a disproof finishes a `/math-proof:siege` run depends on where the goal came from. In this skill from the math-proof plugin, an open-ended task leaves the first-round choice of goal to the judge, the sub-agent that plans the rounds, and if that choice is shown false the judge sets another goal and keeps going. When the problem statement supplied the claim, disproving it settles what was asked. Only in that second case does the run stop on a ledger line reading "REFUTED: [GOAL] …".